The send gate of the supplier-quote-request skill, in the Claude for Manufacturing plugin, limits how far a buyer's approval reaches. Its wording is: "A yes covers the drafts shown, to the suppliers shown." Approval of three drafts to three named suppliers therefore does not extend to a fourth. If a supplier is added later, the skill has Claude write that supplier its own draft and show it to the buyer before anything about it is recorded.